**Does the default of 25 subagent threads in self-hosted Claude Managed Agents mean 25 that are actively running?**

No, it means 25 threads that the session holds, busy or not. A subagent thread counts toward `limits.max_live_subagent_threads` until it's archived or terminated, so an idle thread still occupies a place. A session with 5 working threads and 20 idle ones is at the default limit, and its agent can't start another subagent.

The cap applies per session. You can set it anywhere from `1` to `4000`, and its environment variable is `CMA_LIMITS__MAX_LIVE_SUBAGENT_THREADS`. Agents started by dynamic workflow runs don't count toward it, because `workflows.max_live_threads` limits those.